An intern asks Claude to model a company but has gathered no filings and has done no background research. She wonders which gap will hold up the work.

Under Task 2 (Financial Modeling) of the initiating-coverage skill in Anthropic's anthropics/financial-services repository, only the missing financial data blocks progress. The task requires one of three inputs. A public company needs its latest 10-K (annual report) and recent 10-Qs from SEC EDGAR. A private company needs financial statements or estimates from available sources. Alternatively, the user supplies pre-extracted historicals holding 3-5 years of clean income statement, cash flow and balance sheet data.

Company research from Task 1 is optional business context. If input verification fails, the skill tells Claude to stop and obtain access to financial statements (10-K or equivalent) before proceeding. The intern therefore needs the filings first, and the research can be absent.